A weather-newsletter agent needs to download from many websites, so its developer lets the sandboxes reach the whole internet and assumes that no network test runs at launch. The pods still won't start.

Self-hosted Claude Managed Agents on Kubernetes runs startup checks in every sandbox pod, and the `egress.mode` value in `cma-values.yaml` decides which addresses get tested:

| Tested destination | `publicInternet` | `gateway` | `closed` |
| --- | --- | --- | --- |
| Cluster's API Service, cloud metadata services | Yes | Yes | Yes |
| Internet addresses, node and cloud DNS addresses | No | Yes | Yes |
| Cluster DNS (servers in the pod's `/etc/resolv.conf`, TCP port 53) | No | No | Yes |

A sandbox that can connect to any tested address refuses to start. This developer runs `publicInternet`, so the open path leads to the cluster's API Service or a cloud metadata service. The `worker` container's log names the address.